**How Anthropic's changelog pictures fast mode in code**

To show fast mode on Claude Opus 5.5 in two settings, Anthropic illustrated its announcement of the end of the research preview with two pieces of code. One covers Python and the other covers Microsoft Foundry, which Opus 5.5 fast mode reached for Azure-hosted deployments. In the Foundry example, a JSON body uses the name `claude-opus-5-5-fast`. In the Python example, the code card sets this on Opus 5.5:

```python
speed="fast"
```